# Review of a managed settings proposal for Claude Code

An administrator manages Claude Code in the terminal from the Enterprise Admin Console and proposes these keys for the managed settings on every developer computer:

```text
enforceAnthropicSignIn
requiredMinimumVersion
allowedProviders                                (without "anthropic")
sandbox.filesystem.allowManagedReadPathsOnly    (true)
```

**`enforceAnthropicSignIn`.** The proposal names no organization. With neither `forceLoginOrgUUID` nor `allowedAdminConsoleOrgUUIDs` beside this key, no session will start on a cloud provider or a custom base URL, so add one. The key applies only when Claude Code can read the managed settings that set it. It does improve `claude mcp` commands by making them download your settings first. Without it, `claude mcp list` and similar commands can rely on an out-of-date stored copy, and on a computer whose managed settings name your organization they can ignore `allowedMcpServers` in your console JSON. `claude mcp add` can then refuse a listed local server while **Allow local MCP servers** is off.

**`requiredMinimumVersion`.** This limits old versions that lack the organization sign-in, which ignore your settings and `enforceAnthropicSignIn`. Neither key should be set on a computer that also runs Claude Desktop on your provider, so "every computer" needs an exception.

**`allowedProviders`.** Sign-in keys are checked locally, and a developer who changes how Claude Code starts can reach the Anthropic API under another login without your settings. Omitting `"anthropic"` limits that, provided developers don't need direct Anthropic API access. If they do, only controls outside Claude Code remain.

**`allowManagedReadPathsOnly`.** The key is in the right place, since the console can't set it. It stops a developer's `sandbox.filesystem.allowRead` from overriding `sandbox.filesystem.denyRead` and `Read` deny rules. Remove it if you use **Block reads outside working directories**, which would no longer reach sandboxed commands.